**How do tools get connected to Claude Tag, and does every user have to set that up?**

In Claude Tag, Anthropic's product for using @Claude in Slack, tools that have an API are configured using Agent Identity. With that setup, Claude acts under its own identity in the organization's systems. It can query, act and report back in the Slack thread where the work is happening. Individual users don't repeat the configuration: admins configure access once, and everyone else just types @Claude to put Claude to work.